**Q: What's the basic pattern for giving Claude memory of a chat over the Claude API?**

Keep one list of messages for each conversation. Since the Claude API doesn't remember earlier messages, that list is how Claude knows what has been said. Three rules apply:

1. Save every message in the list, both what the user writes and what Claude replies.
2. Send Claude the whole list with each new message.
3. Don't change what's already in the list.

An online clothing shop that answers return questions for two customers would therefore hold two lists, one per conversation. When a customer writes again, the app sends Claude that conversation's full list, with the earlier messages exactly as they were.